An invention already on the market, disclosed publicly two years ago, or plainly an abstract idea shows an obvious disqualifier. A new mechanism, a technical advance, a recent conception, or use kept secret counts as an obvious go-ahead. Cases that fall between those groups are left to a prior-art search and to review by a registered practitioner. This is how `invention-intake`, a skill of the ip-legal plugin in Anthropic's claude-for-legal repository, defines what its first-pass screen looks for.